A print-on-demand T-shirt store runs a TypeScript agent that uploads artwork through a tool. The developer wants failed uploads written to the console while Claude deals with them, and needs a safe way to walk through the results.

In the TypeScript SDK's tool runner (beta), `runner.generateToolResponse()` supplies a turn's tool results before they're sent to Claude. Guard the value before iterating: confirm that it exists and that its `content` isn't a string. A block counts as a failure when its type is `tool_result` and `is_error` is set.

```typescript
for await (const message of runner) {
  const toolResultMessage =
    message.stop_reason === "tool_use" ? await runner.generateToolResponse() : null;

  if (toolResultMessage && typeof toolResultMessage.content !== "string") {
    for (const block of toolResultMessage.content) {
      if (block.type === "tool_result" && block.is_error) {
        console.error(`Tool error: ${JSON.stringify(block.content)}`);
      }
    }
  }
}
```

`runner` is created with `client.beta.messages.toolRunner(...)`. Replacing `console.error` with a thrown `Error` would stop the loop instead.